Restoring a backup of a self-hosted Claude Managed Agents server can restart scheduled deployments, the feature that runs agents at set times. The restore undoes pauses and archives that were made after the backup was taken, so schedules that you had stopped can run again. The order of steps prevents this: pause the restored schedules first, and start a server only afterward.